Offboarding a customer doesn't erase every trace of their encryption key. On Claude Platform, a company can archive the customer's linked Enterprise Frontier Safeguards workspace and delete their user profile, and Anthropic's record of an attached key remains undeletable. Because attaching can't be undone and a key isn't required, decide before creating the workspace, and during the beta speak with the Anthropic account team before registering one. A registered key is picked in the Console's **Create workspace** flow or sent to the Admin API as `external_key_id`.